**Q: When a Managed Agents session refers to an uploaded file, does that file then belong to the session, invisible to everything else?**

No. The Claude Files API doesn't scope a file to a session, a conversation, or an end user. The unit of isolation is the workspace that the file was uploaded to. Any API key with access to that workspace can access any file uploaded there, whichever session, chat, or person the file was meant for. If two sets of files must stay apart, put them in different workspaces and access each set only with keys scoped to its workspace. Within a single workspace, the record of which file belongs to which user has to live in your application.